**Switching a running session to `bypassPermissions`**

A TypeScript Agent SDK session can begin in one permission mode and be changed later with `setPermissionMode()`. Moving to `bypassPermissions` from a different starting mode has a prerequisite: a flag in the `query()` options that is off unless you turn it on. Calling `setPermissionMode()` is therefore not enough on its own for that switch. The flag to set to `true` is `allowDangerouslySkipPermissions`.